**Getting JSON of a chosen structure, or calling local functions, with the Claude Messages API**

A developer who needs model output in a specific JSON shape and a developer who needs the model to trigger functions on the client side can reach for the same feature. In the beta Claude Messages API, that feature is tools, declared in the `tools` array of a `POST /v1/messages` request. The desired shape is written as a JSON Schema in `input_schema`, and the generated JSON arrives as the `input` of a `tool_use` content block.